**A `cleared` event is stored, yet the attestation is still there**

Suppose your newest activity is `cleared` (the logic is the same for `attested`, `changed`, or `renewed`), dated after the `attested_at` of an attestation that the Compliance API's Security posture endpoint still shows. Search for a second activity from almost the same time. Finding one explains the mismatch, since near-simultaneous changes can be stored in either order, and the daily check returns Expected. Finding none means Look into and a single contact with Anthropic support. Combinations that fit no other decision-table row are also Look into, with one review flag.